**Truncated Claude reply: bigger limit or less thinking?**

*Got `stop_reason` `max_tokens`. What do I change?*

Decide whether the request needed the reasoning. On the Claude API, that stop reason means thinking and answer text together hit the `max_tokens` limit, and there are two ordinary fixes:

- **The reasoning was needed:** raise `max_tokens` so that thinking and the answer both fit.
- **The reasoning wasn't needed:** lower effort, so that the limit you already have goes to the answer.

A third case arises when thinking used all of `max_tokens`. Resumable Messages lets Claude continue that same reasoning in another request.

If you raise the limit a lot, the SDK can refuse a non-streaming request that could run longer than 10 minutes. Stream it and collect the final message with the SDK's helper.